To break sales and marketing cost into its components in an Excel financial model, a schedule can list headcount, compensation per head, personnel costs, marketing spend and other costs above the total, then express the total as a percentage of revenue. That layout, with rows such as `S&M Headcount`, `S&M Comp per head`, `Marketing Spend` and `Total S&M`, is the Sales & Marketing template in Task 2 (Financial Modeling) of the initiating-coverage skill, found in the equity-research plugin of Anthropic's financial-services repository.